**Q: I saw something called Amplitude in the Claude plugin marketplace. Is that a separate app, or what is it exactly?**

It is a plugin. Amplitude appears among the plugins in the Claude marketplace on claude.com, and its listing describes its purpose as letting you use Amplitude the way an expert analyst would. The short description on the listing opens with "Use Amplitude like an expert", and the longer one frames it as using Amplitude "as an expert analyst". So the idea is that someone working with Amplitude analytics gets analyst-level handling of it through the plugin. The marketplace page also offers a link to view the plugin's source, and it showed 2,318 installs at the time it was captured.